A dean of undergraduate studies has three campus polls about AI on his desk, and he distrusts all of them. He suspects that students' answers on a form differ from what they do at midnight before a deadline, and he wants evidence of a different kind.

"Anthropic Education Report: How university students use Claude" suits this need. It describes how university students bring Claude into their academic work, and it is drawn from real conversations rather than surveys. That gives the dean something to set beside his questionnaires. The report is one of the Anthropic Education Reports listed in Claude Academy's "Collaborating with AI" collection.